The working folder in a Claude Cowork design drift review is a single folder on the user's machine that holds the review material: production screenshots, the pull request diffs under review, the tokens file and the component inventory. The user gives Claude access to it in the Claude desktop app. Claude then reads from the folder and writes the drift report back into it. An example is `Design-QA / Sprint-42`, containing `prod-settings-billing.png`, `pr-4821-billing-panel.diff` and `tokens.json`.